**I've been writing type definitions for our integration with the Claude API, and I've reached the Academy Enrollments types. It looks to me like the actor type has just one variant, the user one, even though the status type has several. Is that correct, or have I overlooked something?**

That's correct. In the Claude API's Academy Enrollments reference, the `AcademyEnrollmentActor` type is defined with a single variant:

```
AcademyEnrollmentActor = AcademyEnrollmentUserActor
```

`AcademyEnrollmentUserActor` is the only option listed for it. The contrast you noticed is real: `AcademyEnrollmentStatus` has four variants, covering enrolled, in progress, completed and withdrawn, while the actor type has one. Both types are documented with the `AcademyEnrollment` object, which is one member's record in one Claude Academy course and is listed through `GET /v1/organizations/academy/enrollments`.